**Q: New to all this, so sorry if it's obvious! Do AI agents actually act any differently when they're in a space with the whole team, or is it only more convenient for us humans?**

The agents benefit too. Claude Academy's course "Building effective human-agent teams" says that when agents and humans work together in a shared space, the agents are able to be more proactive and more personalized. The course calls this arrangement multiplayer AI, as opposed to single-player AI, where each person uses AI alone. In the shared space, requests such as summarizing a meeting's decisions or updating the calendar are visible to every human and agent, so the agents work from the same context as the team.